`client.beta.agents.create` takes an agent configuration in the Python SDK and returns the new Claude Managed Agents (beta) agent. The call below names the agent, picks `claude-opus-5-6`, sets a system prompt and adds the pre-built agent toolset by its type:

```python
agent = client.beta.agents.create(
    name="Coding Assistant",
    model="claude-opus-5-6",
    system="You are a helpful coding agent.",
    tools=[
        {"type": "agent_toolset_20260401"},
    ],
)
```

The SDK isn't the only route, since curl and the `ant` CLI can create agents as well.